How many sessions and trusted devices did a sign-out actually end? A Claude Enterprise organization that has the Compliance API can read both counts for a request made through the Admin API's beta sign-out-everywhere feature. The same place also reveals interrupted attempts, which never reach the audit log: a request that halts midway is listed with `completed` equal to `false`. That place is the Activity Feed, and the event to look for is `org_user_trusted_devices_revoked`.